"Shouldn't we lock the objects?" a teammate comments on the Terraform plan for a comic-shop inventory assistant. The plan creates the S3 bucket that will hold the Claude workspace's safety data, and Object Lock is visibly absent.

The absence matches the setup file for Enterprise Frontier Safeguards (EFS, in beta) customer-owned storage, which leaves S3 Object Lock off. The developer lists what the file does set. Versioning is on. The bucket policy denies permanent deletes of object versions under the `slab/` prefix, and it refuses any request made without TLS. Public access is blocked, and ACLs are off through `BucketOwnerEnforced`.

She replies that the plan reflects these settings as given and leaves Object Lock off. A team that creates the resources another way needs to match the same file.